Links sometimes open in a tab nobody asked for. If Claude clicks a "Pricing" link through the Claude API's browser use tool (`browser_toolset_20260801`) and that happens, it would need `list_tabs` to find out, unless your application says so. The click's `tool_result`, carrying `"toolset_name": "browser"`, should contain text like `Clicked element ref_5.` and a `browser_state` block. That block lists every tab, flags the one left active with `"active": true`, and names the newcomer in a `tab_opened` entry:

```json
"state_changes": [{ "type": "tab_opened", "tab_id": "tab-2" }]
```